Requests from a laundromat loyalty app's server keep failing to authenticate during login with Claude accounts. The developer checks the secret twice and finds it correct. The server's OAuth library is sending it as a username and password in a header, the way it does for other login providers.

That style is HTTP Basic authentication, and signing in with Claude (a Beta Service) doesn't support it for client secrets. A confidential client, an app with its own back end, puts the secret in the request body under the field name `client_secret`.

If the code was adapted from a signed-JWT setup, two fields should also come out. `client_assertion_type` and `client_assertion` belong to requests that authenticate with a client assertion, and `client_secret` takes their place. The fix is to configure the library to send the secret in the body.